The `inference_data_privacy` block of `anthropic_beta_workspace`, in the Anthropic Terraform provider (public beta), has members that depend on what Anthropic has enabled for the organization. `transcripts_storage`, and a `safeguards_storage` set to `external`, require that the organization be enabled for External Storage. `human_review` requires that it be enabled for human review control. Setting one of these members before Anthropic has enabled the matching capability makes the apply fail with a 400.